**I assumed every Haiku model throws out past thinking. So moving from Claude Haiku 4.5 to Claude Haiku 5.5 won't help my prompt caching, right?**

That assumption is mistaken: Claude Haiku 5.5 keeps thinking from all earlier turns by default, which allows cache hits across a conversation at the cost of more context window use.

The models that strip earlier thinking by default are Claude Haiku 4.5 and, on platforms that still serve them, Claude Sonnet 4.5, Claude Opus 4.1, Claude Opus 4, and Claude Sonnet 4. On those five, a user message that isn't a tool result removes all earlier thinking blocks (Claude's reasoning content), and the messages cache misses from the first of them. Thinking block clearing changes the default in either direction.